Pasting a private IP address into an agent's settings was a museum-audio-guide startup's first attempt at pointing Claude to its internal documentation tool. That tool is a Model Context Protocol (MCP) server with no public address.

With an MCP tunnel on Claude Platform (research preview, Claude API), each exposed server receives a hostname under the tunnel domain, and that hostname is what Claude uses:

```
docs.<your-tunnel-domain>
```

There are two places to put it. The developer can attach the hostname to an agent in the Claude Console, or pass it to the Messages API through the MCP connector. When a request arrives, the proxy, Anthropic's routing component running in the startup's network, reads the hostname to select the upstream server. It also validates that the upstream IP lies within an allowed range, so the tool's address has to fall inside that range.